**Q: Just checking: the TRES Finance rollup skill is meant to ask me before it creates any rules?**

Yes. The tres-rollup-rules skill in the TRES Finance plugin for Claude Code requires Claude to present the full proposal and wait for your explicit approval before calling the create mutation, `createSubTransactionRollupRules`.

Several things come before that approval. Claude must always run the Step 2.5 rollup_review gate, which validates proposed rules, before presenting anything. After the analysis it must produce both an HTML report and a proposal table, explain the reasoning for each proposed rule, and give a brief conversational summary once the report is presented. You can then approve all the rules, approve specific ones by number, give feedback for a new analysis, or cancel.